**`403 linked_billing_required` in Claude Platform linked billing (beta)**

`linked_billing_required` tells you that Anthropic has limited your organization to billing customers, so it can't pay for Claude API requests itself. Resending with `bill_to: "self"` doesn't work for such an organization. The first cause to check is a request that bills no customer: it neither sets `bill_to: "user_profile"` in `billing_policy` nor uses a customer's access token. Send it again as a request that the customer pays for. Requests that send `billing_policy` need the beta header `user-profiles-billing-2026-10-01`.